# Troubleshooting: Plugin version uploads in the Claude Plugins API

These entries cover Create Plugin Version, `POST /v1/organizations/plugins/{plugin_id}/versions`, which Claude Enterprise organizations use to upload a new version of a Plugin. Error codes appear in the response body at `error.details.error_code`.

## The files seem not to arrive

Look at the names of the multipart parts. The API reads parts named `files[]` and does not read a part named plain `files`. With cURL, the working pattern is:

```bash
-F 'files[]=@SKILL.md;filename=skills/review-pr/SKILL.md'
```

## The manifest is missing or mismatched

Two requirements apply to the manifest, the file `.claude-plugin/plugin.json`. It must be among the uploaded files, and its `name` must equal the `name` of the Plugin identified by `plugin_id`. Compare the two names if the manifest was edited or copied from another Plugin.

## HTTP 409 with `skill_name_taken`

This refusal applies when the Plugin is in the organization's library marketplace. The new version adds a skill whose name belongs to an organization skill that the Plugins API does not list. Since the conflicting skill is unlisted, searching through the API will not reveal it; the response gives the name in `details.skill_name`. The version is refused as long as it adds a skill under that name.

## HTTP 503 with `registration_pending`

The upload was not lost. This code means that the version was stored but is not yet usable. A later version create on the same Plugin completes it, so the way forward is another Create Plugin Version request for that Plugin.

The 409 and the 503 differ in what they leave behind: `skill_name_taken` refuses the version, while `registration_pending` reports one that has already been stored.